A backend job that registers end customers on the Claude API may run as a service account, provided the account has the developer role or higher; the same minimum applies to a person. An Admin API key won't do, even though it covers most organization-management endpoints. The job calls `/v1/user_profiles` with either a Developer API key or a token scoped to `workspace:developer`.